Whether a research preview MCP tunnel in Claude Enterprise keeps its domain after migration depends on what it runs today. If the ID, domain, and connectors survive, the path is an upgrade, and that path applies to tunnels on a `3.0.0-alpha` release. Long calls may be cut while it happens. If the domain changes, the path is a replacement with a brand-new tunnel. Replacement is the only option for a tunnel showing the banner "This is a beta tunnel", since such a tunnel can't be upgraded in place.